Drafting a message to tell a game studio's programmers that they now have an AI coding agent, a tools engineer lists features and install steps. A teammate reading the draft asks, "What will you say when someone wants to know what happens to the code it reads?" She has nothing to point to.

The Claude Code communications kit expects exactly that: "Where does my code go?" will be the first reply to a Claude Code launch. Its pre-send checklist therefore calls for a security or data-handling link to be ready before the announcement goes out. The link can be the Data Usage page or the studio's internal equivalent. She picks one and fills it into the [Data Usage] placeholder of the kit's standard announcement, in the paragraph headed "Where your code goes," so readers get the answer along with the launch news.